**Decision guide: getting per-member usage and cost from Claude for Government**

**Do you need usage broken down by person?**
The Analytics API fits that need. Claude for Government release 2026.11.10.2 added it in beta, and it returns an organization's usage and estimated cost down to each member. The results include names and email addresses, and the cost figures are estimates.

**Has the API been turned on?**
It is off until someone enables it. An owner or a tenant administrator turns on **Analytics API** under Config > Admin Console.

**Are you allowed to create a key for usage data?**
Release 2026.11.12.1 changed who can create an Admin API key that reads **Usage and cost reports**. Compare your role:

- An Owner of the organization can create it.
- A Primary Owner of the organization can create it.
- A tenant administrator can create it when acting as an Owner in that organization.

If none of these describes you, ask someone who holds one of those roles.

**Where is the page for keys?**
In the organization admin portal it is called **Admin API keys**. Older instructions may call it **Compliance API**, which was its name until release 2026.11.10.2.

**Do older keys have to be replaced because of the rename?**
They don't. Existing keys kept working after that release. The visible difference is that a key created on the renamed page starts with a different prefix, so two valid keys in one organization may begin differently.